Whose app connection does a shared Claude artifact use? Normally the viewer's own, because every person has to connect their apps themselves. A dashboard shared with live sharing differs, displaying results that come through the sharing editor's connection. This is how things work in Team and Enterprise organizations that have turned on Enable artifact connectors, the setting for artifacts that read from and write to connected apps.